**Decision guide: will the commercial-legal cold-start interview run?**

The cold-start-interview skill in the commercial-legal plugin of Anthropic's anthropics/claude-for-legal repository writes a team practice profile, the config file at `~/.claude/plugins/config/claude-for-legal/commercial-legal/CLAUDE.md`. It is intended for the plugin's first use, for a missing or placeholder-filled profile, and for requests such as "onboard me", "let's get started", "set up the plugin" or "configure commercial contracts". What it tells Claude to do depends on the state of that file.

**No file at the config path.** Start the interview. One case changes this picture: if a populated CLAUDE.md without `[PLACEHOLDER]` markers exists at the cache location `~/.claude/plugins/cache/claude-for-legal/commercial-legal/*/CLAUDE.md`, the skill has Claude copy it to the config path and show what was migrated.

**The file contains `<!-- SETUP PAUSED AT: -->`.** Greet the user and offer to resume from the part where setup paused.

**The file has `[PLACEHOLDER]` or `[Your Company Name]` markers and no pause comment.** The template was never completed, so offer either a fresh start or a resume from where the placeholders begin.

**The file is populated, with no placeholders and no pause comment.** The plugin is already configured, and the interview is skipped unless `--redo` or `--side <sales|purchasing>` is passed. When `--redo` is absent, Claude is to ask whether the user wants to re-run and warn that this overwrites the profile. A run with `--redo` interviews the user again and shows a diff before overwriting:

```
/commercial-legal:cold-start-interview --redo
```

The command's other two flags do narrower jobs. `--side sales|purchasing` repeats only one side's playbook, and `--check-integrations` only re-probes integrations.